**User-level profile keys missing from a Mac's computer-level profile**

If a Mac's user-level profile sets Claude Desktop keys that its computer-level profile lacks, the app says so at launch. An administrator deploying Claude for Government clears the condition by deleting the user-level profile or by copying the extra keys into the computer-level one, followed by a full quit and relaunch. Users will report a message beginning "Ask your IT administrator to put every Claude setting in this Mac's machine profile". Before version 19.9903.0, they see a box starting "Claude's settings on this Mac need attention from your IT administrator".